After turning on request logging for his Claude Agent SDK agent, a data engineer named Kwame opens a saved request body and searches the system prompt for the text his hook returned. It isn't there, and he suspects the hook failed.

He is reading the wrong part of the request. Hook output returned as `additionalContext` reaches Claude as a system reminder, a piece of context that Claude Code places in the conversation. In a logged Claude Code request, reminders are in the `messages` array.

They take one of two forms there. A reminder can sit inside a user message, enclosed in `<system-reminder>` tags. On some models it is instead a message of its own whose role is `system`. Kwame should search the array for the tag and also scan for `system`-role entries before deciding that the hook's text never arrived.